**Q: The run log shows that the agent skipped one of my Agent Skill's instructions and burned time on pointless steps. That's the agent's fault and not the skill's, surely?**

Both behaviors can point back to the skill. The log you're reading is the execution transcript, the full record of what the model did during an eval run, and its job is to reveal why things went wrong. When the agent ignored an instruction, the instruction may be ambiguous, so check how it is worded. When the agent spent time on unproductive steps, the instructions behind those steps may need to be simplified or removed from the Agent Skill.